A grain-market briefing service has three wishes for Claude's online research: filter retrieved content, skip cached copies of pages, and control what is included in the response. The developer needs to know which tool version introduced each.

The web search and web fetch server tools on the Claude API are versioned by capability:

| Capability added | Web search | Web fetch |
| --- | --- | --- |
| Dynamic content filtering | `web_search_20260209` | `web_fetch_20260209` |
| Cache-bypass option | | `web_fetch_20260309` |
| Response-inclusion control | `web_search_20260318` | `web_fetch_20260318` |

The filtering versions add to their predecessors, `web_search_20250305` and `web_fetch_20250910`. The cache-bypass option is a web fetch addition. Old and new versions are all current, so the choice depends on whether the service needs the new capability. None needs a beta header, and supported models vary by tool version.